**Error for an organization that uses customer-managed encryption keys**

An organization that uses customer-managed encryption keys (CMEK) can send a Claude API request that is not supported for such an organization. The status for that beta error is HTTP 400, and its `details` object has the type `BetaCMEKOperationUnsupportedErrorDetails`. In the Claude API's Beta reference, the error code assigned to this case is `cmek_operation_unsupported`.

```
error_code: "cmek_operation_unsupported"
```